**The MCP Inspector CLI's proxy agent**

The proxy agent, the part of the MCP Inspector CLI that handles proxied connections to remote HTTP/SSE servers, is loaded lazily. A run without a proxy therefore pays nothing for proxy support. Using a proxy calls for no Inspector-specific flag either: the conventional environment variables `HTTPS_PROXY` / `HTTP_PROXY` (and their lowercase forms) select the proxy, and `NO_PROXY` exempts hosts.